**How to rotate OAuth tokens on an `anthropic_beta_vault_credential`**

In the Anthropic Terraform provider, the `anthropic_beta_vault_credential` resource keeps the OAuth secrets for an MCP server in write-only arguments under `auth.mcp_oauth`. Terraform never stores a write-only value, so editing the secret alone is invisible to it. Each secret has a version companion, a number that you change to make Terraform send the new value. Setting a write-only argument needs Terraform 1.11 or later.

To replace the access token that is sent to the MCP server:

1. Put the new token in `access_token_wo`.
2. Change `access_token_wo_version` to a different number. The configured token then goes to the API in place.
3. Set `expires_at` to the new token's expiry, written in RFC 3339 and lying in the future. If you skip this step, the new token keeps the old expiry.

After a rotation from version `1`, the three arguments inside `mcp_oauth` look like this, with placeholders in angle brackets:

```terraform
access_token_wo         = "<new access token>"
access_token_wo_version = 2
expires_at              = "<new expiry, RFC 3339>"
```

To replace the refresh token, work inside `auth.mcp_oauth.refresh`. The sensitive, write-only `refresh_token_wo` is the OAuth refresh token that the API uses to get a new access token when the current one expires.

1. Put the new value in `refresh_token_wo`.
2. Change the number in `refresh_token_wo_version`, which sends the value to the API in place.

The same rule covers the OAuth client secret, `client_secret_wo`, and its companion `client_secret_wo_version`. All three companions (`access_token_wo_version`, `refresh_token_wo_version` and `client_secret_wo_version`) accept any number, and the number itself is never sent to the API. Only a change in it matters.